**Reporting browser tabs and downloads back to Claude**

After your browser executes a browser toolset member call from the Claude Messages API, you can report every open tab, which one is active, and any side effects, meaning opened tabs and changes in download state. Two limits apply: error results and results for other tools can't carry the report, and one `tool_result` holds no more than one. Side effects go in the optional `state_changes` field of this block, named `browser_state`.

```json
{
  "type": "tool_result",
  "tool_use_id": "example_id_6",
  "content": [
    {"type": "browser_state", "tabs": [{"tab_id": "t1", "title": "", "url": "", "active": true}]}
  ]
}
```